Saving and reloading a conversation often alters its surface form. A serializer may sort JSON keys or write `1.0` where `1` was sent, a cleanup step may trim whitespace from the ends of a text block or drop text blocks holding only whitespace, and a plain string may come back as one text block with the same text. On the Claude API, replayed thinking blocks stay valid through each of these, because the preserved-thinking prefix check, which detects edits ahead of a thinking block, disregards them.